Choosing a model that can't continue an incomplete block leaves a Claude request with one place to pause: immediately following a server tool call or a server tool result. Requests with an output format or a strict tool share that constraint, as do some that set `stop_sequences`. These four cases are the restricted requests under Resumable Messages, the beta feature enabled by the header `resumption-2026-10-08`.